For each area of a Claude rollout, a government department has two roles to identify: who can say yes and who does the work. Anthropic planned to cover this question of whom to bring in, and also to show how to get started, using a simple roadmap and a template worksheet for each attendee to complete for their own department. Both topics appeared on the agenda of the webinar listed for January 20, 2027, as "Best Practices for Government: Expanding Claude Across Your Department".